**Which tools does Mem give Claude for collections?**

Seven of the tools on Mem's Claude Marketplace listing deal with collections, the groupings that Mem notes can be added to and removed from:

- `list_collections`
- `create_collection`
- `search_collections`
- `get_collection`
- `delete_collection`
- `add_note_to_collection`
- `remove_note_from_collection`

The first five act on collections themselves, and the last two move a note into or out of one. One of the listing's example prompts shows a request that involves a collection: "Create a note from this chat and add it to our GTM collection." Mem is the AI notebook whose knowledge base you connect to Claude, and these collection tools sit alongside its tools for individual notes.